After editing a prompt file, platform engineer Yusuf wants his change to take effect in a fresh cloud build. In Anthropic's archived riv2025-long-horizon-coding-agent-demo, the Docker image must be rebuilt and pushed whenever code or prompts change, while `make deploy-infra` is only needed if infrastructure changed. The onboarding guide's order is:

```bash
make deploy-infra
make show-config    # Get ECR_URI
aws ecr get-login-password --region us-east-1 | \
  docker login --username AWS --password-stdin <ECR_URI>
docker build --platform linux/arm64 -t <ECR_URI>:latest .
docker push <ECR_URI>:latest
make update-runtime-env
make reset
gh issue create --repo YOUR_ORG/YOUR_REPO \
  --title "[MVP] Canopy Build" \
  --body "Build the Canopy app as specified in BUILD_PLAN.md."
gh api repos/YOUR_ORG/YOUR_REPO/issues/ISSUE_NUM/reactions \
  -f content=rocket
make trigger ISSUE_NUM=N  # or use gh workflow run
```

The rocket reaction, from an authorized approver, makes the issue eligible. Two steps carry warnings: `make update-runtime-env` replaces all environment variables on the AgentCore runtime, silently wiping any missing from that target, and `make reset` wipes the `agent-runtime` branch.